**Different plugin catalogs for different people**

Yuki manages a third-party (3P) deployment of Claude Desktop. She pushes one list of plugin catalogs to all laptops through MDM (device management software), but designers and engineers want different ones, and she has been considering separate device groups.

The list is `allowedPluginMarketplaces`, a beta key that provisions plugin marketplaces. Claude Desktop v1.19367.0 (2026-07-07) updated it so that it can be delivered per-user through the bootstrap server, the server that supplies configuration to the deployment. Yuki can have that server return one `allowedPluginMarketplaces` value for a designer and another for an engineer. A bootstrap response that omits the key leaves MDM-provisioned marketplaces in place. Omitting it therefore clears nothing, and users whose response lacks the key keep the marketplaces she pushed through MDM.